Setting `response_inclusion` to `"excluded"` on the Claude API web search tool (`web_search_20260318` or later) has two exceptions. Results from direct calls, where Claude searches without going through code, always come back in full. So do results from code execution calls that paused before completing. The API keeps both kinds whole so that the application can send them back in the next request. Only results consumed by a completed code execution call in the same response are dropped.